**Our throttle for the Claude Messages API tracks one tokens-per-minute number, prompts and responses added together. Is that the right model of the rate limit?**

That matches the old scheme. On November 20, 2024, Anthropic replaced the Messages API's single tokens per minute rate limit with two limits: input tokens per minute and output tokens per minute. Input tokens are the ones that you send, and output tokens are the ones that Claude generates.

A throttle that watches only the sum can misjudge your headroom, since a workload with long prompts draws mostly on the input limit while one with long responses draws mostly on the output limit. Track the two counts separately. Your current limits appear on the Rate Limits tab in the Developer Console.